**`notifications/subscriptions/acknowledged`**

`notifications/subscriptions/acknowledged` is the message a Model Context Protocol (MCP) server sends after a client's `subscriptions/listen` request, in the Subscribe and Notify pattern of specification revision 2026-07-28. After this acknowledgment the stream stays open. The `notifications/*` messages that the server sends on it from then on are tagged with a `subscriptionId`.